**Q: When a Claude conversation gets clogged with outdated tool output, I throw it away and begin a fresh one. I figured that was the only fix. Is it?**

There is another way: context editing. This Claude Platform feature removes old `tool_result` blocks, the returned outputs of earlier tool calls, from the conversation history once they've served their purpose. You trim them and carry on in the same conversation, with no restart.

Context editing fits long conversations where early results are no longer relevant. A long agent loop might generate hundreds of intermediate results that helped at the moment they arrived but aren't needed anymore. Those blocks keep consuming the context window until they are removed.